# Troubleshooting: `ghe_webhook_signature_invalid` in the Compliance API feed

**Symptom.** Activities of type `ghe_webhook_signature_invalid` appear in the results of `GET /v1/compliance/activities`.

**Meaning.** Each one is a `GheWebhookSignatureInvalid` object, which records that webhook signature validation failed. It carries an `actor` and a `ghe_configuration_id` string, the ID of the GitHub Enterprise (GHE) configuration concerned. Its other fields are the optional `id`, `created_at`, `organization_id` and `organization_uuid`, and none of them gives a reason for the failure.

**Gathering context.** The feed can show what admins did to the same configuration.

1. Note the `ghe_configuration_id` of the failed validation.
2. Request the three types that record admin changes to GHE configurations:

   ```
   GET /v1/compliance/activities?activity_types[]=ghe_configuration_created&activity_types[]=ghe_configuration_updated&activity_types[]=ghe_configuration_deleted
   ```

3. Keep paging until `has_more` is `false`, since a page can hold fewer than `limit` activities while more remain.
4. Keep the activities whose `ghe_configuration_id` matches. All three types carry that string, along with an `actor`.
5. In the `ghe_configuration_updated` records, look at `webhook_secret_updated`. A value of `true` means that the webhook secret was replaced in that update.

Four sibling flags in the same records report other replacements: `custom_ca_certificate_updated` for the custom CA certificate, `github_app_client_secret_updated` for the GitHub App client secret, `github_app_private_key_updated` for the GitHub App private key, and `read_replica_hostnames_updated` for the read replica hostnames. All five flags are optional and can be null.

**Limit.** The feed cannot be used to compare an old webhook secret with a new one, because secret credentials are never recorded in an update activity.